`ConfigChange` and `FileChanged` are Claude Code hook events that respond to changing files. `ConfigChange` fires when a configuration file changes during a session. `FileChanged` fires when a watched file changes on disk, and the hook's `matcher` field specifies which filenames are watched. Hooks are user-defined handlers that Claude Code runs automatically when their event fires.